Four empty functions sit in the repository of a warehouse robotics firm: `latestSignedHead`, `signingKeys`, `treeHashes` and `rawEntries`. Their author wants to check Anthropic's tamper-evident record of access events and needs a path for each. The Access Transparency transparency log (beta, read through the Compliance API under `https://api.anthropic.com/v1/compliance/transparency_log/`) supplies all four:

- `GET /checkpoint` gives the latest signed checkpoint, a short text stating the log's origin, size and root hash.
- `GET /keys` gives the verifier key set, the public keys that sign checkpoints.
- `GET /tile/{level}/{index}` gives a tile of Merkle hashes.
- `GET /tile/entries/{index}` gives an entry bundle of leaf bytes, a leaf being the serialized form of one event.

Checkpoints, tiles and entry bundles follow the C2SP tlog-tiles wire format exactly, so the parsers behind those functions can be written to that open specification.